`Mail.Read`, `Mail.ReadBasic`, and `Mail.Read.Shared` are among the Outlook permissions that Claude's Microsoft 365 connector requests when a user authenticates with a work or school account. `Mail.Read` reads email messages. `Mail.ReadBasic` reads email metadata, namely sender, subject, and date. `Mail.Read.Shared` reads emails in mailboxes the user has access to. They are delegated permissions, so Claude sees only mail that the user can already view.